**Q: What's the worst mistake lead-finder can make?**

The lead-finder skill in Anthropic's Small Business plugin, which builds prospect lists for owners, names a fabricated email address as its most damaging failure. That means an address constructed from a naming pattern and presented as fact. According to the skill's gotchas file, sending to guessed addresses at volume gets the owner's sending domain flagged. The damage then reaches the owner's real customer email and lasts for months. It is also hard to trace, because the owner will not connect the trouble to a prospect list from six weeks earlier. The skill therefore tells Claude to mark any pattern-matched address as inferred and not verified.